**Q: We're planning a multi-agent build, and I assumed we have to commit to a single coordination pattern and stick to it. True?**

No. Anthropic's "Building Effective AI Agents" guide says organizations frequently combine patterns to create robust, scalable solutions that match their specific business requirements. The guide does distinguish the patterns, and it locates the core difference in their coordination philosophy: centralized control (a supervisor delegates to specialized agents), distributed autonomy (agents collaborate peer-to-peer), and structured orchestration (agentic workflows define the sequence and conditions for tasks). Those three philosophies help you understand what each part of a system is doing, but the guide does not present them as mutually exclusive choices.